KoalaFix is a connector listed in the Claude marketplace. It gives a software team one shared memory when that team uses more than one AI tool, and its listing sums this up as "One memory for every AI tool on your team." The intended users are software teams of 3 to 15 people. Questions about KoalaFix go to support@koalafix.com.